**Q: We have an old routing whose part number isn't in the item master, but it's really close to a part we're quoting now. Will the plugin just use it?**

It will not. In Anthropic's Claude for Manufacturing plugin, such a routing is never used to quote a part it merely looks like. A routing is the list of operations for making a part. When no rung of the normalization ladder (the ordered key clean-up steps tried during a join) matches the routing's part number to the item master, the data-consolidate skill reports it under Class 1, orphan records, by the name "routing with no matching part". The report includes the routing's operations and proposes no automatic fix. The part was either renamed, retired, or never set up in the item master.